**Zoom Cobrowse SDK session events**

The session events reference in the `zoom-cobrowse-sdk` skill (`references/session-events.md`) covers the event types of the Zoom Cobrowse SDK for web co-browsing. The skill sits in the partner-built Zoom plugin for Claude, in the GitHub repository anthropics/knowledge-work-plugins, and its index lists nine events:

```
pincode_updated
session_started
session_ended
agent_joined
agent_left
session_error
session_reconnecting
remote_assist_started
remote_assist_stopped
```